# A pairing session: first steps with `cache_control`

*A new engineer and a mentor add prompt caching to a Python service that calls the Claude Messages API.*

**New engineer:** Do I have to pick a particular model?

**Mentor:** Every active Claude model supports prompt caching, and it works alongside tool use and vision. Keep in mind that modifying tool use settings, or changing whether the prompt has images, breaks the cache.

**New engineer:** What is the smallest change I can make?

**Mentor:** Put `"cache_control": {"type": "ephemeral"}` at the top level of the request body. That is automatic caching. The other route is an explicit breakpoint, meaning `cache_control` on at least one content block. Your requests end with a different customer question each time, so mark the policy text yourself:

```python
client = anthropic.Anthropic()

response = client.messages.create(
    model="claude-opus-5-6",
    max_tokens=1024,
    system=[
        {
            "type": "text",
            "text": policy_text,
            "cache_control": {"type": "ephemeral"},
        }
    ],
    messages=[{"role": "user", "content": customer_question}],
)
```

**New engineer:** Only one marker?

**Mentor:** For most prompts, yes. The write happens only at the block you mark. `policy_text` is the last block that stays identical from request to request, so each later request reads that same entry.

**New engineer:** Would anything go wrong if I marked the question instead?

**Mentor:** It is safe to put `cache_control` anywhere. It just would not produce reads. A breakpoint on something that changes every request, like arbitrary user input or a timestamp, writes a fresh entry each time and never hits. Keep it at the end of the stable prefix, ahead of whatever varies.